**Q: We want to alert whenever someone changes Claude's settings in a Slack channel. A newer `updated_at` means a setting changed, doesn't it?**

A newer value doesn't establish that. In the Anthropic Terraform provider's `anthropic_beta_claude_tag_slack_channel` data source, `updated_at` is the time Claude Tag's record of the channel last changed. It moves on every change to a setting, but it can also move when something that no response holds changes. A later value therefore says to read the channel again, not that a setting changed.

The timestamp also misses one kind of change: attaching or detaching a Bundle does not by itself move `updated_at`. For an alert about settings, treat a later timestamp as the cue to read the channel again and compare the values in `settings`.